**Confining a key to request headers and its own hosts**

A key given to an agent should be injected into request headers alone and be usable only with the hosts it was issued for. Claude Managed Agents, a beta feature, supports this through vaults: store the key as an environment variable credential, an option that self-hosted sandboxes lack, and adjust two settings on it. The host restriction comes from choosing `limited` for the credential's `networking` (`Networking` in C# and Go). The headers-only placement comes from `injection_location`, written `injectionLocation` in Java and PHP and `InjectionLocation` in C# and Go.